An accounts payable clerk at a manufacturer matches vendor charges against a spreadsheet whose rows are named after the Standard and Premium seats on Claude Enterprise. This month, the Anthropic line items carry a name that matches neither row.

The new name comes from the Claude Enterprise seat migration, in which Anthropic converts every Standard and Premium seat in an organization to a single usage-based seat. Three things change on the migration date. Seat type labels switch from Standard or Premium to Claude Enterprise. Billing line items use the new Claude Enterprise seat name, which explains what the clerk sees. Finally, SCIM group mapping labels may need updating if the company provisions users from its identity provider through SCIM, so the clerk's IT colleagues should check those. The organization itself stays the same, and no new one is created.